**I'm picking a different workspace for program traffic because our Legacy ZDR one has no access. Will any non-ZDR workspace do?**

Only one that meets two conditions. The Cyber Verification Program must be turned on for that workspace, and the workspace must use either Enterprise Frontier Safeguards (EFS) or Anthropic-managed storage. EFS is the beta that keeps stored prompts and responses in your organization's own cloud account.

Meeting the storage condition alone isn't enough, and EFS doesn't enroll you in the program, so apply for it separately. Your Legacy ZDR workspace lacks access because no data retention exemption covers the program for it. Its requests get standard cyber safeguards, and the Claude Mythos models that come with the program aren't available there.